`claude_chat_created` is an example of an activity-type string in the Claude Compliance API. Strings of this kind serve as filter values: they can be passed to the `activity_types[]` filter of the Activity Feed, the endpoint at `GET /v1/compliance/activities`. Calling that endpoint takes a key with `read:compliance_activities` or the read-only audit scope `read:org_audit`; a key with neither gets a 403 `permission_error`.